**Briefing: Harness Loop by Thinh Le**

Harness Loop by Thinh Le is a plugin listed in the Claude plugin marketplace. Its listing calls it "a portable process for AI coding agents" and names five stages that a piece of work passes through in order: UI design, technical design, write, review and verify.

**Who makes it.** The developer is Thinh Le, and the listing shows the developer tier as Verified. That label refers to the developer: Verified plugins come from developers whose identity Anthropic has verified.

**What it contains.** The plugin includes five stage skills and five role agents. Each skill covers one stage of the loop, and each agent is named as the owner of one stage.

| Stage | Work | Skill | Owning agent |
|---|---|---|---|
| 1 | UI design | harness-ui-design | designer |
| 2 | Technical design | harness-tech-design | architect |
| 3 | Write | harness-write | builder |
| 4 | Review | harness-review | reviewer |
| 5 | Verify | harness-verify | verifier |

**Preparing a project.** One command, run inside the project, records that project's facts and guardrails:

```
npx @thinhledev/harness init
```

The same command also sets the project up for Codex.

**Remembering the names.** All five skill names begin with `harness-` and end with the activity of the stage, while the agents carry the names of job roles. The pairing that is least obvious from the names alone is stage 2, where the harness-tech-design skill is matched with the architect agent.